Diego handles IT for a twenty-person consultancy. A partner has asked him to set things up so that Claude can talk about the businesses visiting the firm's website, and Diego's first question is how Claude would see that information at all.

The answer is the Leadfeeder connector, which gives Claude access to the user's Leadfeeder data. Leadfeeder is the service that shows which companies are on a site and how well they fit the ideal customer. The connector is included in the Leadfeeder plugin for Claude, alongside the plugin's six skills, such as Daily Visitor Brief and Find My Buyer. So Diego gets both pieces in one package. The partner installs the plugin, signs in with their own Leadfeeder account, and then describes to Claude what they want.